If CAISey, the assistant of CAIS, offers a list of households in which no name matches, or in which several do, Claude stops asking. It also stops when CAISey repeats the which-household question after Claude's one permitted reply in that thread. In each case Claude hands back what CAISey listed under the status `IDENTITY MISMATCH`. The `notes` field records each other listed household in CAISey's own spelling, in the form "CAISey also listed: <name>". Anthropic's Claude for Financial Advisors plugin gives these steps in `ask-caisey.md`.